**Claude for Word: questions from a team rollout**

These answers cover Claude for Word, the Word add-in within Claude for M365.

*Why does the add-in list fewer models than Claude.ai?*
Claude for M365 includes only a curated subset of Claude models, the ones that work best for Office tasks. The organization's model access settings narrow things further, since a model appears only if the user's role permits it.

*Our admin deployed the add-in through Microsoft Foundry. Do our Claude.ai model access settings control the list?*
No. With Microsoft Foundry, Amazon Bedrock, Google Cloud Vertex AI, or an LLM gateway, the available models are determined by that platform and by the admin's configuration.

*Why did yesterday's conversation appear when I opened the pane?*
In a document where you have used Claude before, the pane reopens your latest conversation for that document and displays a notice about it. Choose **New chat** to begin again.

*I renamed the file and now see a Continue button. What does it do?*
In a copy of the document, or the same document under a different name or folder, the pane offers the earlier conversation without reopening it automatically. **Continue** reopens it.

*Will Word activity show up in our Enterprise audit logs?*
It will not. Enterprise organizations with the Compliance API enabled do get Claude for Word sessions there, because the Compliance API is a separate feature from audit logs. That coverage needs no additional setup and uses the same Compliance Access Keys.